The policy-starter skill, part of the ai-governance-legal plugin in Anthropic's claude-for-legal repository, tells Claude to hold a scope interview before writing any AI usage policy text. The interview settles which sections the policy must cover, who the audience is, and what the deployment context is. The instruction is explicit: "Do not skip to drafting." Claude asks which sections are needed and lets the user pick them, then builds each picked section.